**Q: What's in the morning report from Claude for Manufacturing?**

The `daily-production-report` skill covers output against plan, OEE (overall equipment effectiveness) with its three components shown separately, and the downtime log ranked both by minutes and by how often things stopped. Scrap and downtime appear in dollars rather than counts. The report also shows what moved since last week and the exceptions that need a decision today. For each exception, the skill drafts one specific schedule move and traces what that move displaces. According to the plugin's README, a supervisor otherwise spends 60 to 90 minutes assembling this by hand.